**Q: I've shipped Flutter apps before but never with Zoom video. What does a session look like from start to finish, and which part runs on my server?**

The Zoom plugin for Claude, a partner-built plugin in the anthropics/knowledge-work-plugins repository, lays out a typical four-step flow in its Flutter Video Sessions use case for apps built on the Zoom Video SDK:

1. The backend signs a short-lived Video SDK JWT (JSON Web Token).
2. The Flutter app initializes the SDK and binds event listeners.
3. The app joins the session and activates media and helpers, which drive features such as chat, share, recording or transcription.
4. The app leaves and cleans up explicitly.

Signing the JWT is the step assigned to your backend. The remaining three steps happen in the Flutter app.